**Summarizing a report versus sending an email**

Two Claude API tasks are both stuck past their deadline. The first summarizes a report, and running it again does no harm. The second calls a tool that sends an email, and running it again could send a duplicate. Only the first qualifies for a backup attempt, begun at the deadline, with the application accepting whichever of the two attempts completes first. That pattern is called a hedged request, and safety under double execution is its condition of use.